**We run on Claude Platform on AWS. Which call gets one of our customers into the Verification Portal?**

Use the Create Enrollment URL endpoint, part of the beta User Profiles API:

```
POST /v1/user_profiles/{user_profile_id}/enrollment_url
```

You call it for a specific user profile, and it creates a link that sends that profile's end customer to the Verification Portal. The profile ID in the path has the form `uprof_...`. The response contains the link in its `url` field and an expiry time in `expires_at`, so you pass the link on to the customer before it lapses.

This is the route for Claude Platform on AWS. If you later make the same kind of request on the Claude API, create an action URL there instead of an enrollment URL.